`output_config` on a `fallbacks` entry is applied differently by the two Claude API betas for server-side fallback. With `server-side-fallback-2026-07-01`, it combines with the request's `output_config` field by field. With `server-side-fallback-2026-06-01`, it replaces the whole object. The structured outputs format otherwise carries over to the fallback model. Under the 2026-06-01 beta, an entry's `output_config` that has no `format` clears it. Under the 2026-07-01 beta, a `null` `output_config` or `format` clears it, as in this entry:

```json
{ "model": "<fallback model ID>", "output_config": { "format": null } }
```